**What's the kubectl one-liner for sessions at risk in an upgrade from 0.16.0?**

*Self-hosted Claude Managed Agents on Kubernetes. Two environments, namespaces `agents-dev` and `agents-prod`.*

Run this twice while the old release is still up, substituting `agents-dev` and then `agents-prod` for `cma`:

```bash
kubectl -n cma logs deployment/cma-dispatcher --since=6m \
 | grep "could not check the claim's session" | grep "403 Forbidden"
```

Read the session from each line after `session_id`. These are sessions that were deleted or lost in a restore, and an upgrade from 0.16.0 or earlier can permanently delete their `/workspace` volumes. The dispatcher, which manages an environment's sandboxes, writes the lines every 5 minutes. If a session you expected isn't listed, wait and rerun the command before copying files out with your own Kubernetes tools.